Scripts in a florist network's delivery agent read a courier's API key from an environment variable, and the developer wants to store that key as a vault credential. A self-hosted Claude Managed Agents server accepts vault credentials of type `environment_variable` only when it works with the egress gateway, a proxy through which sandboxes reach outside hosts.

The gateway is off by default. To turn it on, set `egress.gateway_enabled: true` and supply three required settings:

- `egress.gateway_key_file`: the path of a file with the key that the gateway presents to the server.
- `egress.ca_cert_file`: the path of the PEM certificate of the gateway's certificate authority.
- `egress.gateway_proxy_address`: the `host:port` at which sandboxes reach the gateway's proxy port.

Don't stage these values ahead of time. While `egress.gateway_enabled` is `false`, the server doesn't start if any other egress gateway setting is present.